**Listing a local MCP server in the Claude directory**

Suppose a developer has built an MCP server that runs locally over stdio and wants it available through the Claude directory. Packing it as an MCP Bundle (MCPB, an `.mcpb` file for Claude Desktop) and submitting that file will not work, since the directory has closed MCPB submissions. The supported path is to put the local server inside a plugin, then submit that plugin to the directory.